The quickstart `anthropic_beta_environment` resource of the Anthropic Terraform provider (beta) creates an isolated cloud container, the place where a Claude Managed Agents agent's tools run.

```hcl
resource "anthropic_beta_environment" "sandbox" {
  name = "quickstart"

  config = {
    cloud = {
      networking = {
        limited = {
          allow_package_managers = true
        }
      }
    }
  }
}
```

Networking is set to `limited`, and `allow_package_managers` is `true`. Under this combination, the container reaches package registries and code hosts and nothing else.